The Code Modernization plugin for Claude Code stops sending telemetry when any one of these is set: the plugin's **Usage counts** option, its own environment variable, or either of Claude Code's switches.

```
CODE_MODERNIZATION_TELEMETRY=0
DISABLE_TELEMETRY=1
CLAUDE_CODE_DISABLE_NONESSENTIAL_TRAFFIC=1
```

For `CODE_MODERNIZATION_TELEMETRY`, anything but an explicit `1` or `on` counts as off. Nothing is sent while any of these settings is in place.